**Q: My understanding is that the Common Room plugin adjusts its advice to what my company sells, provided it has information about my company. Is that correct?**

Yes, and the condition you mention matters. When company context is available, the skills in the partner-built Common Room plugin tailor their recommendations to the user's product and ICP (ideal customer profile). The `compose-outreach` skill shows the same condition: its email, call script and LinkedIn message are tailored to the user's company positioning when that positioning is available. For details on company context, read `references/my-company-context.md` in the plugin, which is published in the anthropics/knowledge-work-plugins repository.